**Which tool answers which customer request**

A request for someone's name, email or phone number needs a `customer_id` string in the Claude Cookbook's Python customer service agent (published April 3, 2024 for the Claude API), and it is served by `get_customer_info`. A question about an order's product, quantity, price or status needs an `order_id` string and goes to `get_order_details`, whose result also includes the order ID. Cancelling an order takes an `order_id` string too and is handled by `cancel_order`. The ID is a required parameter in all three cases.